On his first day with a company laptop, a backend developer tries to connect the database tool he used at his last job. He runs `claude mcp add` in Claude Code and gets:

```text
Cannot add MCP server: enterprise MCP configuration is active and has exclusive control over MCP servers
```

His syntax isn't the cause. The message means `managed-mcp.json` is present on the machine. Administrators deploy this file to give every user a fixed set of MCP servers, and servers that users configure in Claude Code don't load while it is in place. The file is delivered with administrator privileges, so the request belongs with his administrator.

Colleagues who had a terminal session open when the file took effect saw a different sign, a notice beginning `Your organization now manages MCP servers on this computer`.